An online furniture store lets Claude import supplier catalogs, a job that takes minutes, and then overwrite prices in bulk. The catalog text is written by outsiders and is full of markup, and the developer was passing it to Claude unchanged.

With async tools on the Messages API, the late `tool_result` of a slow call holds untrusted text. The result should say where the text came from and escape its angle brackets. In Python:

```python
def label_output(supplier: str, output: str) -> str:
    escaped = output.replace("<", "&lt;").replace(">", "&gt;")
    return f"Output of the catalog import for {supplier}:\n" + escaped
```

An error message that quotes the output needs the same treatment. The price overwrite is a risky tool, so it needs another safeguard: before starting the work, the tool should check its approval and its values against the store's own records.